**Q: My understanding is that in the Zoom Video SDK for Linux, one delegate interface acts as the sink for raw frames from both video and screen share. Is that correct?**

Yes. That interface is `IZoomVideoSDKRawDataPipeDelegate`, which the Linux API reference in the Zoom plugin for Claude (`anthropics/knowledge-work-plugins`) describes as the video/share raw data sink. It has two callbacks. `onRawDataFrameReceived` passes a `YUVRawDataI420*`, the SDK's handler for raw YUV data in I420 format. `onRawDataStatusChanged` passes a `RawDataStatus`, an enum whose only two values are `RawData_On` and `RawData_Off`.

```cpp
class IZoomVideoSDKRawDataPipeDelegate {
public:
    virtual void onRawDataFrameReceived(YUVRawDataI420* data) = 0;
    virtual void onRawDataStatusChanged(RawDataStatus status) = 0;
};

enum RawDataStatus {
    RawData_On,
    RawData_Off
};
```